**Q: I build agent orchestrators on MCP. Handles as plain strings work fine for calling tools, so what would formally declaring them actually buy someone like me?**

You would be able to identify which values are live state without parsing tool descriptions. SEP-2567 (Sessionless MCP via Explicit State Handles, created 2026-03-11) names three purposes for that knowledge: compaction, hand-off and cleanup. Under the SEP, a handle such as `basket_id`, an ID the server mints for cross-call state, is an ordinary string with nothing to mark it, so its role is inferred from naming and descriptions. The benefit depends on a possible follow-up Model Context Protocol proposal, since SEP-2567 itself does not include a way to declare handles.